# Pre-Deployment Checklist: Adding a Service to a Claude API Organization That Holds Priority Tier

Priority Tier is committed input and output capacity per minute on the Claude API, tied to a specific model version. Work through these items before a new service starts calling the Messages API from an organization with such a commitment.

- [ ] **The model supports service tiers.** Support on the Claude API covers select models only: `claude-haiku-4-5-20251001`, `claude-sonnet-4-6`, `claude-opus-4-5-20251101`, `claude-opus-4-6`, `claude-opus-4-7`, `claude-opus-4-8` and `claude-fable-5`.

- [ ] **Someone has chosen a `service_tier` value deliberately.** Omitting the parameter means `"auto"`, under which the new service spends Priority Tier capacity when it is available and uses the organization's other capacity otherwise. The only alternative value is `"standard_only"`.

- [ ] **Low-stakes calls leave the commitment alone.** Passing `service_tier="standard_only"` confines a request to standard tier capacity, so it takes nothing from the Priority Tier allocation that other services depend on.

- [ ] **The plan does not assume a new commitment.** Priority Tier capacity commitments can't be purchased any more. If the new service needs guaranteed capacity, contact Anthropic sales at https://claude.com/contact-sales.

- [ ] **Monitoring captures the Priority Tier headers.** An `"auto"` request to a model with a commitment returns limit, remaining and reset headers for input and for output tokens:

```text
anthropic-priority-input-tokens-limit: 10000
anthropic-priority-input-tokens-remaining: 9618
anthropic-priority-input-tokens-reset: 2025-01-12T23:11:59Z
anthropic-priority-output-tokens-limit: 10000
anthropic-priority-output-tokens-remaining: 6000
anthropic-priority-output-tokens-reset: 2025-01-12T23:12:21Z
```

- [ ] **Dashboards label those headers as eligibility.** Their presence marks a request as eligible for Priority Tier, including one that was over the limit.